**Running the Claude Code sandbox in an unprivileged Docker container**

By default, Claude Code's Linux sandbox mounts a fresh `/proc`, and bubblewrap cannot do that in an unprivileged Docker container. The workaround is to reuse the `/proc` that the container already has, through a bind mount. Sandboxed commands can then see process information that would otherwise be hidden, which weakens security and is acceptable only if the surrounding container already isolates the work well enough. On Linux and WSL2, the only supported platforms, you opt in by changing the Boolean `sandbox.enableWeakerNestedSandbox` from `false` to `true`.